A vinyl record shop has Claude write liner-style notes for its stock in a background job. So that the import script can match notes to records, the developer asks Claude to begin every answer with the catalog number, then parses it back out of the text.

The Message Batches API on Claude Platform makes that trick unnecessary. Each result in the TypeScript SDK has two parts. `result.custom_id` is the identifier given to the request when the batch was created, so the catalog number can go there. `result.result` is the outcome, and its `type` is `"succeeded"`, `"errored"`, `"canceled"` or `"expired"`.

```typescript
for await (const result of await client.messages.batches.results(messageBatch.id)) {
  console.log(`[${result.custom_id}] ${result.result.type}`);
}
```

The parsing approach only works when text comes back. `custom_id` sits beside all four outcome types, so the shop can also tell which records errored, expired or were canceled.